# Worked Example: Reviewing a One-Line Tagline

Suppose a marketer pastes this illustrative tagline into the marketing-claims-review skill from the product-legal plugin of Anthropic's claude-for-legal repository:

> Revolutionary. The only platform that does X. Never goes down.

"Revolutionary" is a vague or subjective claim, an assertion with no measurable content, like "You'll love it". The skill still notes that jurisdiction, context and audience determine whether such wording is actionable.

"The only platform that does X" is comparative, because it implies competitors, and comparative claims get heightened scrutiny. It is false if any other company does X. The skill's fix is "The first platform to..." when that is true, or dropping "only".

"Never goes down" is an absolute claim, one that a single counter-example makes false. The skill's pattern is "99.9% uptime" supported by an SLA (service-level agreement) that defines the figure. Whether a qualification cures the issue in the applicable jurisdiction has to be researched.

Each checked claim gets a block recording the exact quote, type, substantiation status, call, suggested fix and a one-line reason. The third claim's block might read:

```markdown
**Claim:** "Never goes down"
**Type:** Absolute
**Substantiation on file:** Unknown
**Call:** ⚠️ Needs rewording
**Suggested fix:** "99.9% uptime"
**Why:** One counter-example makes it false; the figure needs an SLA that defines it.
```

The other available calls are ✅ Fine, ⚠️ Needs substantiation and 🔴 Cut. In the final output any 🔴 blocks lead, followed by ⚠️ and then ✅.

Because the asset is a tagline under 50 words, the skill requires the suggested revision to be the rewritten line itself, which the marketer can paste directly. A description of what changed is never acceptable for an asset this short.